**Disabling auto-compact for one session only**

Sometimes you want Claude Code to skip automatic compaction of the conversation for just one session, without editing a settings file. An environment variable covers that case: `DISABLE_AUTO_COMPACT`. It works alongside the `autoCompactEnabled` setting, and off always wins between them. Whichever of the two switches auto-compact off, the other has no power to switch it on again, so a settings file containing `{"autoCompactEnabled": false}` keeps it off whatever the variable says.